A product manager, Aiko, is drafting a roadmap in a private Slack channel and needs the main complaints from the public `#customer-feedback` channel. She has been copying messages across in batches so that Claude can see them.

The copying is unnecessary. Claude Tag, which is Claude working inside Slack, can read another public channel that Claude is a member of. Reading works when she asks from a public channel, a private channel, a group DM, or a one-to-one DM with Claude. Aiko can tag `@Claude` in her private channel and ask for a summary of recent messages in `#customer-feedback`.

One exception applies: Claude can't read the other channel when the channel or group DM where she asks includes guests. If a guest is in her roadmap channel, she can ask from a one-to-one DM instead.